The `STACK.md` template in Anthropic's On-Call Kit (anthropics/oncall-kit) lists eight capabilities: `metrics`, `logs`, `pager`, `code`, `alert-channels`, `incidents`, `deploys` and `flags`. A capability is a role that the kit's skills refer to in place of a vendor name. Each one has a table row, and a header line above the table gives the generation date, the channel and the prober:

```
Generated: {{date}} · Channel: {{#channel}} · Probed by: oncall-setup

| Capability | Bound to | Probe result | Notes |
|---|---|---|---|
```